A logistics analyst's agent runs scripts that call a freight-rate API, and she wants the calls to work without the agent ever reading the key.

The `environment_variable` credential in a Claude Managed Agents vault does this. It is keyed by `secret_name`, stored as an opaque placeholder, and substituted only at egress, so the agent never sees the value. An optional `injection_location` `{header, body}` scopes where in the outbound request the substitution happens. The API default is both; credentials created in the Console use the header only.

The credential has its own `networking.allowed_hosts`, controlling which hosts the secret is used for. That list is separate from environment-level networking, and both must allow the freight API's host.

Two limits apply: this credential type is not yet supported on self-hosted environments, and it breaks SigV4 or other signature-based clients.